A default session name such as `my-app-3f` is what Claude Code began giving interactive sessions you never named, starting in v2.1.196. The name appeared in session listings and in the output of this command, which belongs to the research-preview agent view:

```bash
claude agents --json
```

The same release introduced the `.orphaned-` suffix. A transcript that was misread as empty on restart was renamed with that suffix instead of being deleted.